**Q: Each time a returning user opens a new Claude Managed Agents session, they have to explain again that they want short replies and metric units. Isn't the agent supposed to keep that?**

Not by default. A Managed Agents session begins with a fresh context, and when it ends, the state the agent accumulated goes with it, so the next session knows nothing about those units.

The feature you want is a memory store, currently in beta. It is a collection of text documents that outlives individual sessions, and you attach it to a session so the agent can read and write it. User preferences like these are a core use, along with project conventions, prior mistakes and domain context. What the agent records in one session is there for a later session that attaches the same store.